Onboarding people into a Claude Enterprise organization and offboarding them from it can be done from an IT team's own systems, Anthropic said on July 14, 2026. Sending invites and removing members are among the operations available for this work. The capability is aimed at IT and admins and comes through the Admin API, whose user management features were announced as a beta.